**Working through tools one at a time with the Anthropic Python SDK**

You want `claude-opus-5-6` to finish a multi-step job while your code deals with only one tool request per turn. The opening request and every follow-up take the same arguments, so a small helper can hold them. After each response that asks for a tool, `next(...)` picks out the `tool_use` block, your `run_tool` function executes it, and two messages join the `messages` history. With `tools` holding your definitions, this is the single-call form of the agentic loop.

```python
import json

import anthropic

client = anthropic.Anthropic()


def ask_claude():
    return client.messages.create(
        model="claude-opus-5-6",
        max_tokens=1024,
        tools=tools,
        tool_choice={"type": "auto", "disable_parallel_tool_use": True},
        messages=messages,
    )


response = ask_claude()
while response.stop_reason == "tool_use":
    tool_use = next(block for block in response.content if block.type == "tool_use")
    result = run_tool(tool_use.name, tool_use.input)
    tool_result = {
        "type": "tool_result",
        "tool_use_id": tool_use.id,
        "content": json.dumps(result),
    }
    messages.append({"role": "assistant", "content": response.content})
    messages.append({"role": "user", "content": [tool_result]})
    response = ask_claude()
```